**The `exp` claim on Claude Tag identity tokens**

The `exp` claim marks when a Claude Tag identity token stops being valid, which is 10 minutes after the token is issued. An OAuth 2.0 authorization server that receives the token from Claude, in exchange for one of its access tokens, should check this claim. The check can allow up to 60 seconds of clock skew.